**Multi-module runtime conflicts in Zoom Rivet**

"Multi-module runtime conflicts" is an entry in the Rivet troubleshooting guide of the partner-built Zoom plugin, in Anthropic's knowledge-work-plugins repository. Its symptom is that one Zoom Rivet module works while another silently fails. The guide gives three checks: every module uses a unique port, event subscriptions target the correct module endpoint, and environment variables are not accidentally shared with the wrong module.